Purchase agreements commonly make a contract "Material" by its annual or aggregate dollar value, its term length, a change-of-control or anti-assignment provision, or exclusivity or non-compete terms. Other common prongs, as these conditions are called, cover top N customer or supplier contracts, real property leases, in-bound and out-bound IP licenses, related-party agreements, government contracts, and contracts outside the ordinary course. Knowing the categories does not replace reading the agreement, whose own list controls. That inventory and warning appear in material-contract-schedule, a skill in the corporate-legal plugin of Anthropic's claude-for-legal repository.